According to the board-minutes skill in Anthropic's corporate-legal plugin, management attendees such as the CFO, CAO or CTO are typically listed separately from directors in the minutes. The skill has Claude ask about guests too: outside counsel, by name and firm, and any investment bankers, auditors or other advisors. For a guest who attended only for specific agenda items, the attendance is noted as limited to that item.